The prompt primitive of the Model Context Protocol (MCP) covers predefined workflows that users trigger. Claude's official chat interface offers an illustration: the conversation starter buttons located below the chat input. These buttons are examples of prompts because they are user-controlled workflows, and each one begins a predefined interaction when the user chooses to click it.